`templates/ONCALL.md` is a file in Anthropic's On-Call Kit (GitHub repository anthropics/oncall-kit) that serves as the template for a team's standing on-call policy. A team copies it to the root of its repo. Every `{{...}}` placeholder is then filled during Phase 2 (Interview) of oncall-setup, the kit's guided setup. Suggestions mined from the team's own incident history may appear in the file as comments, but a human sets every policy value. Because the file is policy, changes to it go by pull request (PR).